Failures from `stream.attachVideo()` in the Zoom Video SDK for Web call for different responses depending on `error.type`. An SDK internal error, reported as `INTERNAL_ERROR`, gets a single retry after a 1000 ms pause. An `INVALID_OPERATION` suggests the user stopped video or is not in the session, so null is returned instead. The try/catch function doing this in the Zoom plugin for Claude's video-rendering guide is named `safeAttachVideo`.

```javascript
async function safeAttachVideo(userId, quality) {
  try {
    const element = await stream.attachVideo(userId, quality);
    return element;
  } catch (error) {
    if (error.type === 'INVALID_OPERATION') {
      console.log('User video not available');
    } else if (error.type === 'INTERNAL_ERROR') {
      await new Promise(r => setTimeout(r, 1000));
      return stream.attachVideo(userId, quality);
    }
    return null;
  }
}
```